Setting a header value on an Anthropic telemetry destination always counts as a change, even if the value matches the previous one, and so does an update that changes the destination's workspace list. Two things don't count: adding or removing a single workspace on that list, and new delivery results in `delivery_health`. The timestamp that follows these rules, recording the last change to configuration or state, is `updated_at` in the Anthropic Terraform provider's `anthropic_telemetry_destinations` data source.